**Onboarding as our Claude Enterprise admin: which endpoint shows budget versus usage for the whole team?**

*I'd also like to know what kind of key to request.*

Call `GET /v1/organizations/spend_limits/effective` in the Spend Limits API. You get one row per current member, and each row holds three things you need: the effective spend limit (the limit that actually applies to that person), the `source` (the level of the scope hierarchy that the limit came from, such as a seat tier or a per-user override), and `period_to_date_spend`.

Ask your primary owner for an Enterprise Admin API key with the `read:spend_limits` scope. They create it in claude.ai. The API is available to Claude Enterprise organizations only, so Claude Platform (Claude Console) organizations can't use it.